Ticket sales for a community theatre go through an assistant in which Claude calls a `reserve_seats` tool. The developer has described the tool's inputs in JSON Schema, a format for declaring the fields and types that a JSON object should have. As a precaution, they also wrote a layer that checks every input and asks Claude to try again if it does not match.

The Claude Platform feature aimed at this concern is strict tool use. It enforces JSON Schema compliance on Claude's tool inputs, which are the arguments that Claude supplies when it calls a tool such as `reserve_seats`.

Strict tool use is separate from the SDK tool runner. The tool runner, in beta on every model, is an SDK helper that runs tools, manages conversation state and provides type safety and validation. For schema compliance of the inputs Claude produces, strict tool use is the feature to adopt.